**Enabling `workflows` on a Managed Agents agent (Python)**

The `workflows` setting turns on dynamic workflows, in which an agent writes a program that runs many agents in the background. In Claude Managed Agents (beta), set `multiagent.type` to `"multiagent_20261001"` and enable `workflows` when defining the agent. With this type, delegation through `subagents` is on by default too, so add `"subagents": {"type": "disabled"}` if you want workflows alone. Amazon Bedrock doesn't offer this type.

```python
agent = client.beta.agents.create(
    name="Contract Reviewer",
    model="claude-opus-5-6",
    system="You review contracts. When you're asked to review more than a few contracts, start a workflow run that reads them in parallel and combines the findings. Review one or two contracts yourself, without a run.",
    tools=[{"type": "agent_toolset_20260401"}],
    multiagent={"type": "multiagent_20261001", "workflows": {"type": "enabled"}},
)
```